A studio making a text adventure game is trying Claude Mythos Preview as its narrator. Players expect a reply right after each command, so the developer looks for a switch that makes the model answer with no reasoning first.

Claude Mythos Preview has no such switch. It always thinks, and a Claude API request that sends `thinking: {"type": "disabled"}` to it fails with a 400 `invalid_request_error`. The way to reduce its thinking is to leave out the `thinking` parameter and lower the effort level, which is set in `output_config.effort`. With `thinking` omitted, Claude Mythos Preview defaults to adaptive mode.

If the game needs thinking fully off, another model is required. Claude Opus 5 and Claude Haiku 5.5 take `"disabled"`, and Claude Sonnet 5.5 takes `"between_tools"`, each at `high` effort or lower.